"Async call" and "running" have precise meanings in async tools on the Messages API. A call is async when its first result, the `tool_result` in the `user` message right after it, has `status: "running"`. It's running from then until its final result, a `tool_result` without that status, is in `messages`. Only calls to custom tools defined in the request can be async, and the model must be Claude Opus 4.8 or newer. The term has no connection to Python's `@beta_async_tool` or `AsyncAnthropic`.